# Comparing the deferral markers in RULEBOOK.md

The Claude Code Migration Kit's rulebook template, `templates/RULEBOOK.md`, requires that every deferred decision in a translated codebase carry a greppable marker, meaning a fixed string that a text search can find. There are three deferral markers, and a fourth, `SAFETY:`, goes on every use of the escape hatch for translations that can't be expressed safely.

| Marker | When it is used | What the agent does | What it carries |
|---|---|---|---|
| `PERF(port):` | A translation is known to be slow but faithful | Keeps it and moves on | One line on what the fast version would be |
| `BUG(port):` | The original behavior is defective, such as malformed output or a crash | Reproduces it bug-for-bug | A repro |
| `TODO(port):` | Neither the mapping table nor the inventory decides the case | Translates to the target's most conservative representation and keeps moving | The open question |

Each marker has its own reasoning. `PERF(port):` exists because the first pass optimizes for correct translation, not performance. `BUG(port):` follows from the BUG rule: behavior matching in Step 6 asserts the defective output, so fixes wait for a flagged post-parity change and arrive as a separate, reviewable commit. The use of `TODO(port):` shown in the table comes from the UNKNOWN rule, which counts UNKNOWN as an answer and does not count a stalled batch as one.

Later steps of the migration use these markers as their queue. For that reason the template calls the format "load-bearing" and tells agents not to vary it.